The Compliance API has to be on before any request goes to a Claude Platform on AWS workspace that uses Enterprise Frontier Safeguards (EFS, beta), and it has to remain on afterward. A request sent while it is off might have no Transcript, one of the records Anthropic sends to your bucket for your team to read. Turning the API on later might not supply it. The **Compliance API** toggle is on the Claude Console's Compliance page.